**`/batch` and WorktreeCreate hooks in Claude Code**

The `/batch` command in Claude Code uses agent worktrees, the working copies its agents run in. Before version 2.1.281 the command ran only inside a git repository. The 2.1.281 release of September 23, 2026 relaxed that limit: `/batch` could also run where a WorktreeCreate hook provides the agent worktrees. The improvement depended on such a hook supplying them, so the two supported cases were a git repository and a setup with a WorktreeCreate hook.